At least 1024, and strictly below the request's `max_tokens`: that is the valid range for a thinking budget on Claude models older than Opus 4.6 and Sonnet 4.6, which came before adaptive thinking. With `max_tokens: 16000`, a budget of 16000 would be out of range. A Ruby SDK request to the Claude API sets the type to `"enabled"` and puts the number in `budget_tokens`.

```ruby
max_tokens: 16000,
thinking: { type: "enabled", budget_tokens: 8000 }
```